**When to follow the upgrade from research preview**

Upgrading from research preview is the fix when an MCP tunnel in Claude Enterprise shows a page in claude.ai that lacks one particular part. An Owner spots the gap by opening the tunnel from the **Tunnels** list. The gap means that the tunnel originated in the research preview, so the Owner should go through that upgrade procedure. The missing part is the section named **Connect tokens**.